**Decision guide: which AI fluency skill does this moment call for?**

Four skills structure Claude Academy's AI Fluency for Small Businesses course: Delegation, Description, Discernment and Diligence. Description and Discernment alternate in a tight cycle, the Description-Discernment loop. Delegation sets the stage for that cycle and Diligence closes it, and this pair is known as the outer loop. Where you stand in a task tells you which skill to use.

**You have a task and have not yet involved AI.** Use Delegation. The question at this point is what is worth handing to AI in the first place.

**You have chosen to hand something over and need to ask for it.** Use Description, which communicates your vision in terms the model can act on.

**A response is in front of you.** Use Discernment. Judge the output critically for quality, relevance and bias, and examine how the collaboration itself is going. The judgment is meant to feed forward, so that your next prompt is sharper than the last.

**The work is nearing its final form.** Use Diligence, which has three parts: verify the product, attribute it, and own it.

Discernment and Diligence both involve scrutiny, but they sit in different places. Discernment belongs to the inner cycle and sends you back to refine the prompt. Diligence belongs to the outer loop and concerns the final product.

None of the four skills transfers the business decision to the AI. The course teaches that AI makes research faster but is no substitute for expertise, and the owner is still the person who decides, using their own business judgment.